Help-center searches by a solar-panel installer's support agent sometimes return a few lines and sometimes whole manuals. Its developer considers cutting down the bulky results but worries that rewriting history will spoil prompt caching.

Anthropic measured such a step, called the prune, on Claude Sonnet 5 on August 19, 2026. It acted on search results over a 2,000-character threshold. On a 20-issue triage job no result was that long, so it rewrote nothing. On the long variant it did reduce caching: the share of prompt tokens read from the cache fell from 95% with no lever to 85%. The run still cost 39% less than the version with only prompt caching and input trimming.

The developer should first check how many search results exceed 2,000 characters, then judge the prune by cost per run rather than by cache share.